**Keeping a tool's name when porting it to Java**

*Our Python service gives Claude a tool named `calculate_sum`, and our prompts mention it by that name. I'm rewriting it with the Claude Java SDK's tool runner. How do I get the same name?*

Choose the class name with that result in mind. The Java tool runner, which is in beta, converts the name of a tool's input class to snake case and uses that as the tool name, so you never write the name as a string. A class named `CalculateSum` becomes `calculate_sum`, in the same way that `GetWeather` becomes `get_weather`.

```java
@JsonClassDescription("Add two numbers together")
static class CalculateSum {
    @JsonPropertyDescription("First number")
    public double a;

    @JsonPropertyDescription("Second number")
    public double b;
}
```

Because the name follows the class, renaming the class later also changes the tool name that Claude sees.